**Doesn't `--workdir` fence the agent in?**

*I start a worker for our self-hosted Claude Managed Agents server with `ant beta:worker poll --workdir ...`. I took that to mean the agent only sees that folder. True?*

No. The agent gets an unrestricted shell that runs as you. Its commands can read everything that you can read and reach anything that you can reach. On the machine that runs the quickstart stack, that includes the keys in `.env`.

Plan around that access:

- Keep the server API key off the machines that run workers.
- Run workers in a container or VM that holds nothing you need to protect.
- For a local experiment, prefer a disposable machine.